`client.beta.organization.rbac_groups.members.add` takes the group ID as its positional argument and the person as the `user_id` keyword. Its counterpart in the Anthropic Python SDK, `client.beta.organization.rbac_groups.members.remove`, does the reverse: the user ID comes first and the group arrives as the `rbac_group_id` keyword. Both change Claude Enterprise group membership and need the `write:rbac_groups` scope.

```python
client = anthropic.Anthropic()

client.beta.organization.rbac_groups.members.add(
    "rbac_group_01UvWxYzAbCdEfGhIjKlMn", user_id="user_01AbCdEfGhIjKlMnOpQrSt"
)

client.beta.organization.rbac_groups.members.remove(
    "user_01AbCdEfGhIjKlMnOpQrSt", rbac_group_id="rbac_group_01UvWxYzAbCdEfGhIjKlMn"
)
```